**Q: `No private key found` when Claude Code commits. I sign commits with an SSH key. Fix?**

Add the private key file to the `sandbox.filesystem.allowRead` list in your user settings. With Bash sandboxing on, Claude Code runs `git commit` in a sandbox that hides saved credentials by default, so a commit signed with an SSH key file fails with `No private key found` until that file is readable.

The cost is that any sandboxed command can read the private key once it's on the list. If your organization restricts `allowRead` to managed settings, ask your administrator to add it. GPG signing is a separate case: `gpg: signing failed: No secret key` is fixed by making the commit outside the sandbox.